**Making an organization's Claude Code setting a ceiling**

An organization's setting can be turned into a ceiling by a managed mod, and `cleanupPeriodDays`, the value used by the retention sweep, is among the settings this covers. The ability comes from a change in Claude Code 2.1.304: a mod's hook is now handed every settings layer and rewrites the merged result. The hooks that were changed in this way are the mods' `settings.read` hooks.